**The Add button for organization MCP servers in Claude Desktop**

**Add**, shown next to a server under **Plugins > From your organization**, starts the browser sign-in for a managed MCP server that has no stored token, and the user gets 30 minutes to finish. No browser window appears until that click. A server that already has a stored token connects when the app launches. Versions of Claude Desktop before 20.3155.0 use **Connect** under **Plugins > Your plugins > Show all** and allow 120 seconds. In all versions, a sign-in started from a test in the in-app configuration window is limited to 120 seconds.